Three completed actions are confirmed to the business owner on a single line at the close of a refund walkthrough in Anthropic's Small Business plugin. The owner learns that the reply to the customer went out, that the refund was issued, with its amount and transaction ID given, and that a note was logged in HubSpot. That line is the final step, labeled Report, of the refund-request example in the ticket-deflector skill.